An administrator checking this afternoon's spend in the Claude Enterprise Analytics API may find cost that belongs to no product and no person. Very recent usage can be reported before it is attributed. Until a later data refresh assigns a product (plus a user, if one exists), the per-user reports `user_cost_report` and `user_usage_report` omit it. In a cost or usage report grouped by `product`, it sits among the rows marked `product: null`, the value for anything not tied to a known product.